`http://127.0.0.1:8400` is the address of the quickstart stack for self-hosted Claude Managed Agents, and a session's container cannot get to the server through it. Copying that value into a per-session production container therefore leaves the worker with an address it cannot use. Pick a server address that the container is able to reach, and supply it to the container in the `ANTHROPIC_BASE_URL` environment variable.